**Q: I'm wary of context bloat. Aren't Skills loaded in full all the time, the same way Project content is always there?**

No, they load differently. In the comparison table of Anthropic's guide "Skills explained" (March 5, 2026), Skills load dynamically, as needed, whereas Project content is always loaded within the project. Skills use progressive disclosure: metadata of ~100 tokens loads first, full instructions (<5k tokens) load when needed, and bundled files or scripts load only as required. The same table gives the timing for the other building blocks. Prompts load each turn, subagents (specialized assistants with their own context windows) load when invoked, and MCP (Model Context Protocol), which connects Claude to external tools and data, is always available.